**Claude Instant and Claude 1 were deprecated together**

Claude Instant and Claude 1 appear as one event in Anthropic's model deprecation history. On September 4, 2024, Anthropic notified the developers using these models of their upcoming retirements. Both families then retired on the same day, November 6, 2024. The event covered `claude-1.0` through `claude-1.3` and `claude-instant-1.0` through `claude-instant-1.2`. These dates hold for Anthropic-operated platforms, including the Claude API, whereas partner-operated platforms such as Amazon Bedrock set their own retirement schedules.